`$ANTHROPIC_CONFIG_DIR` holds the files that result from signing in to the Claude API with the `ant` CLI. Its default location varies with the operating system. Files there are named after the profile, the stored sign-in they belong to. Every run of `ant auth login` writes credentials to `credentials/<profile>.json`. The other file, `configs/<profile>.json`, is created when a profile signs in for the first time.

```bash
# First sign-in under "work": credentials/work.json and configs/work.json
ant auth login --profile work
```